The product information task of a Claude support chatbot has a condition attached: Claude must have the necessary information in its context. In Anthropic's car insurance example, that means the details of electric vehicle coverage have to be available to Claude when a customer asks about them. The requirement might imply that a RAG integration is necessary, where RAG stands for retrieval-augmented generation.